**Q: getting a 403 when updating Slack workspace settings for Claude Tag. bad key?**

The status alone cannot tell you, because four different error codes share it. The Claude API's beta Update Slack Workspace endpoint, `POST /v1/organizations/claude_tag/slack_workspaces/{id}`, can return HTTP 403 with any of these:

- `api_key_scope_missing`
- `claude_tag_writes_not_enabled`
- `compliance_configuration_restricted`
- `organization_level_scoped_api_key_required`

To see which one you hit, read `error.details.error_code` in the response body. Two of the four codes name the API key and two do not, so check the code before changing your key. The endpoint can also return the Claude API's general HTTP errors, in addition to these four codes.